`zoom-oauth` is the skill in the partner-built Zoom plugin for Claude that covers authentication and authorization design. The plugin's Query Routing Playbook, a reference file of the `zoom-general` routing skill, sends a query to `zoom-oauth` when it carries the signals "OAuth, scopes, S2S, token strategy". A developer asking which scopes a Zoom app requires, or how its tokens should be handled, is therefore directed to this skill. The plugin lives in Anthropic's knowledge-work-plugins GitHub repository.